# Questions and answers about using the QuickDesign CLI

**Do ads go live when `quickdesign meta publish` runs?**
They are published as PAUSED Meta ads. The command takes `--account`, `--page` and `--design`, plus an optional `--wait`, and `publish-status <jobId>` polls the publish job.

**What else does the `meta` group of `@quickdesign/cli` show?**
`accounts`, `pages` and `pixels` display connected ad accounts, Facebook pages and pixels. Listings come from `campaigns [--account]` and `adsets`, analytics from `insights`, `report` and `radar` (add `--compute` to `radar` for fresh grades), and stored Meta account settings from `settings`.

**How can a credit cost be worked out?**
The command is `cost [slug] [--category <c>] [-d <sec>] [-r <res>] [--num <n>] [--json]`. It displays model pricing from the live registry, and a slug with parameters makes it compute the exact credit cost.

**Can a video job be collected hours after it was started?**
It can, because the state lives in QuickDesign's backend, the BFF, in tables named `ugc_video_jobs` and `image_generation_jobs`. The README adds that R2 result URLs don't expire. Start the job without `--wait`, extract its id with `jq -r '.request_id'` into a variable such as `JOB`, and later run:

```bash
quickdesign video wait seedance "$JOB" --timeout 1800000 -o ./out.mp4
```

This re-polls the BFF, downloads the video when it is ready, and prints the JSON shape that `--wait` would have printed.

**Must the commands be typed by hand?**
Not once the bundled Claude Code skill is installed. The README says that prompts like "analyze Kizik's recent ads" or "generate a UGC ad for this product page" then route through the skill, which runs `quickdesign …` for the user.